Lena keeps a spreadsheet for her publishing company listing who belongs in the editors' Claude organization, who belongs in the developers' Claude Console organization, and what role each person should have. Every new hire means another row and another manual decision.

Group mappings in the company's Claude single sign-on (SSO) setup address this. Both of Lena's organizations sit under one parent organization, the entity that stores SSO settings shared across Claude and Console organizations. Enabling group mappings lets her control which users are provisioned to which organizations under that parent, and with which roles. She configures groups and assigns users in the company's Identity Provider (IdP), then uses the mappings so that editors are provisioned to the Claude organization and developers to the Console organization, each with the intended role.